Claude Fable and Claude Mythos models have these prices on the Batch API, which processes requests asynchronously at a 50 percent discount:

| Models | Input per million tokens | Output per million tokens |
| --- | --- | --- |
| Fable 5.2, Mythos 5.2 | $4 | $20 |
| Fable 5.1, Mythos 5.1 | $5 | $25 |
| Fable 5, Mythos 5 | $5 | $25 |

All three Mythos versions are limited-access. An organization must be verified through one of Anthropic's verification programs, such as the Cyber Verification Program, and requests access by applying to the program that covers its use case.